**Q: My Ruby script sends a message to a Claude Managed Agents session, then opens the event stream. Sometimes the start of the reply is missing. Why?**

The order is backwards. A session's stream, delivered over server-sent events (SSE), carries only what happens after you open it, so anything the agent emits between your send and your connect never appears on it. Open the stream, send the `user.message`, then iterate:

```ruby
stream = client.beta.sessions.events.stream_events(session.id)

client.beta.sessions.events.send_(
  session.id,
  events: [{
    type: "user.message",
    content: [{type: "text", text: "Summarize the repo README"}]
  }]
)

stream.each do |event|
  puts event.type
end
```

These calls live in the Ruby SDK's `client.beta` namespace. The method is `send_` with a trailing underscore, a spelling that avoids shadowing Ruby's `Kernel#send`.